SEP-2260, the Model Context Protocol (MCP) proposal created 2026-02-16, identified three server behaviors that require changes. A server is affected if it tries to start server-to-client requests on standalone HTTP GET streams, if it tries to send them independently of client operations, or if its background tasks try to invoke them. The requests concerned are `roots/list`, `sampling/createMessage` and `elicitation/create`, while `ping` is exempt. An affected server needs an alternative design.